**Retrospective: the admin profile that stayed active**

*What happened.* Tomás needed an access token with the `org:admin` scope for the Claude Admin API, which manages organization members, workspaces, invites and API keys. With the latest `ant` CLI, in a shell he keeps for administration, he ran:

```bash
ant profile list
unset ANTHROPIC_API_KEY
ant auth login --profile admin --admin
export ANTHROPIC_AUTH_TOKEN=$(ant auth print-credentials \
  --profile admin --access-token)
```

These steps were correct. The asterisk in the list marked `default` as active, and the `unset` was needed because the SDK and CLI prefer the key over the token while that variable is set. He finished and closed the window. The next morning, `ant profile list` in another terminal showed the asterisk on `admin`.

*Why.* The sign-in makes `admin` the CLI's active profile for other shells too. Clients there that use the active profile can run as an admin until someone switches back. Closing the window undid only the environment variables.

*Fix.* He ran `ant profile activate default`. The `admin` profile still kept its credential on disk, and he would not need it for his next admin session, so he ran `ant auth logout --profile admin`, which revoked its tokens on the server and deleted the credential.

*Notes for the team.*
- Someone with no other profile should run `ant auth logout --all`, which revokes the tokens on the server and removes every profile and credential.
- Switching profiles does not affect a shell that still exports `ANTHROPIC_AUTH_TOKEN` with `ANTHROPIC_API_KEY` unset: the SDK and CLI send that token on every call. Close that shell, or unset the token and set `ANTHROPIC_API_KEY` again if you use it.